# Decision Guide: Speaking to Claude on a Phone

Claude for iOS and Claude for Android offer two ways to use your voice. This guide covers the choice between them and a second choice about recordings.

## Decision 1: dictation or voice mode?

| You want to... | Use |
|---|---|
| Skip typing but still send a written prompt | Dictation |
| Read Claude's answer as text | Dictation |
| Talk with Claude and hear it talk back | Voice mode |
| Hold a spoken conversation in which Claude can use your connected tools | Voice mode |

The features are distinct. Dictation converts speech to text and leads to a text reply, whereas voice mode is a full spoken conversation in both directions.

Your plan does not rule out dictation. All Claude users have it, whether they are on Free, Pro, Max, Ultra, Team, or Enterprise. If you intend to dictate in something other than English, keep in mind that this support is in beta.

## Decision 2: share dictation recordings or keep the default?

**The default.** Once your speech has been converted to text, Anthropic deletes the audio recording. The deletion applies to the audio only, because the prompt itself is saved as text in your chat history.

**The alternative.** People on Free, Pro, Max, and Ultra plans can choose to share their dictation recordings with Anthropic, which helps improve both dictation and voice mode. Those four plans are a shorter list than the six plans that include dictation. Sharing is a choice you make, and deletion after conversion is what happens by default.